**Checking my understanding of the Cowork plugin manifest: `name` is the only field I strictly need?**

That's right. In `.claude-plugin/plugin.json`, the minimal required field is `name`, which must be kebab-case: lowercase with hyphens, no spaces or special characters. The template in Anthropic's create-cowork-plugin skill includes a few more fields:

```json
{
  "name": "plugin-name",
  "version": "0.1.0",
  "description": "Brief explanation of plugin purpose",
  "author": {
    "name": "Author Name"
  }
}
```

The version follows semver format (MAJOR.MINOR.PATCH) and starts at `0.1.0`. Optional fields for a Claude Cowork plugin manifest are `homepage`, `repository`, `license` and `keywords`.